**Why `subject_prefix` is unsafe for Google tokens**

Workload Identity Federation (WIF) lets a Google Cloud workload trade a Google-signed identity token for a short-lived Claude API access token. On the Anthropic side, a federation rule decides which tokens qualify, and its `match` block lists what a token has to carry.

One claim needs particular care. In a Google identity token, `sub` holds the unique ID of the Google service account, an opaque number such as `104892101234567890123`. The value has no stable prefix, so its leading digits cannot be relied on to pick out your accounts.

That property makes prefix matching dangerous. A `subject_prefix` that ends in `*` matches arbitrary service accounts across every Google Cloud project, including projects that belong to other people. Any account that matches could obtain a federated Anthropic token through your rule.

The correct approach is an exact match. Put the complete numeric ID in `claims.sub`, and never use `subject_prefix` for Google tokens. Add `claims.email` next to it, so that a token passes only when the stable ID and the readable service account address both agree with the rule:

```json
"match": {
  "audience": "https://api.anthropic.com",
  "claims": {
    "sub": "104892101234567890123",
    "email": "inference-worker@my-project.iam.gserviceaccount.com"
  }
}
```

The gcloud CLI prints the number to use:

```bash
gcloud iam service-accounts describe inference-worker@my-project.iam.gserviceaccount.com --format='value(uniqueId)'
```

Google never reuses this ID. If someone deletes the service account and later creates another with the same email, the new account fails the `sub` check.